**I'm uploading a Google service account key and an RSA private key as Claude Tag credentials. Is there a maximum size?**

Yes, and it's the same for both: 65,536 bytes. In the Claude Tag API (beta, Claude Enterprise only), that limit applies to `key` in a `gcp_service_account_key` credential and to `private_key` in an `oauth2_jwt_bearer` credential. A larger value returns `400` with no error code.

The limit counts bytes, so encode the text before measuring it. This Python check tests a PEM file before you send it:

```python
from pathlib import Path

private_key = Path("private-key.pem").read_text()
if len(private_key.encode()) > 65536:
    raise ValueError("private_key is over 65,536 bytes")
```